`appendWindowsPath = false` turns off the import of the Windows PATH into WSL, and it is the wrong tool for fixing Node conflicts with an npm-installed Claude Code: it breaks the ability to call Windows executables from WSL. Uninstalling Node.js from Windows should also be avoided by anyone who uses it for Windows development. If nvm is already loaded in WSL and Windows paths still come first, prepend the Linux Node path explicitly:

```bash
export PATH="$HOME/.nvm/versions/node/$(node -v)/bin:$PATH"
```

The advice applies to Claude Code installed with `npm install -g` inside WSL.